Two refusals land on Mei's desk in one week. She maintains AWS for a video production company, and both times Claude reported in Slack that it couldn't fetch a file. Her habit is to widen the role's permissions, but that addresses only one kind of failure.

With a Claude Tag AWS role connection, CloudTrail separates the cases. `AccessDenied` on the sign-in itself, the `AssumeRoleWithWebIdentity` event, means the role's trust policy didn't accept Claude's identity token. Mei checks the `sub` condition, which matches the token's subject, and the condition-key prefix, which must be `identity.anthropic.com/agents:`.

A denied action after a successful sign-in is different: Claude got in, and AWS denied the action. There she checks the role's permissions policy first, then any bucket policy, permissions boundary, or service control policy.